The Zoom plugin's Version Drift troubleshooting guide, written for Zoom Meeting SDK integrations on Electron, begins its control strategy with two steps about versions. The first is to pin the Electron and SDK versions that have been tested. The second is to keep a compatibility matrix, a record of which versions work together, in the project's docs. This partner-built plugin is published in the GitHub repository anthropics/knowledge-work-plugins.